Adaptive thinking is set in a Claude Messages API request with `thinking: {"type": "adaptive"}`. In an agentic loop, where the model calls tools repeatedly, it lets Claude think between tool calls when a result is surprising and skip thinking when it is not. The Claude Cookbook's agentic search harness, built on the Python SDK, uses it with `claude-sonnet-5-5`.

```python
THINKING = {"type": "adaptive"}
request["thinking"] = THINKING
```